The Claude Cookbook's Outcomes example, published May 3, 2026, shows the rubric-grading feature of Claude Managed Agents (beta) on a cited research brief about EV fast-charging economics. A writer agent drafted the brief and a grader agent checked it against seven coverage items and a citation test. The recorded run reached `satisfied` after three grading passes in 12m 56s. Coverage rose from 5 of 7 to 6 of 7 to 7 of 7, with 6 of 6 citations verified. The notebook's model setting defaults to `claude-sonnet-5-5`, and another run will likely give different results.